Samira manages the laptop fleet at a design agency whose developers sign in to the company's own proxy for Claude Code. She prefers that the tool send no analytics to Anthropic, and she wonders about the moments after launch, before anyone has signed in.

The proxy is Claude apps gateway, Anthropic's self-hosted gateway included in the `claude` binary. Once a session signs in to it, Claude Code disables its Anthropic-bound client analytics on its own. Startup analytics from before sign-in are not covered by that behavior. To keep those off too, Samira must deliver `DISABLE_TELEMETRY` in the client-side managed settings on each device.

The automatic shutoff at sign-in is described for Claude apps gateway. With other gateway products, she would check Claude Code's default telemetry behaviors by API provider.